A filename such as `tres_3rd_party_contacts_<org_name>_<date>.xlsx` shows which organization an export of TRES counterparty addresses belongs to and what date it carries. Any space or special character becomes an underscore, and the workbook is written to the outputs directory. Claude is told to name and store the file this way by tres-export-3rd-party-contacts, a skill in the TRES Finance plugin for Claude Code.